The `Assistant` prefill is a Claude API technique with two effects: it bypasses the friendly preamble that Claude might otherwise write first, and it enforces the structure that the developer chose. The developer places the beginning of the desired format in the `Assistant` turn, for example:

```xml
<report>
    <summary>
```

Claude then carries on inside that structure. The technique is limited to models that accept prefilling. Claude 4.6 and later models and Claude Mythos Preview do not, and there the replacements are system prompt instructions or, where supported, structured outputs.